With a finished review in hand, an advisor who has a client meeting coming up wants to know what else can be asked for. The portfolio-rebalance-review skill in Anthropic's Claude for Financial Advisors plugin lists its follow-ups, each offered only when the run can deliver it. Three are further reads on the portfolio that Step 2b, the analytics step, built: thematic and factor exposure, concentration and flagged issues, and a wealth projection. Another is an alternative approach drafted beside the existing plan, either contributions only or a rebalance to the band edge rather than to target. The last is a comparison of current against proposed in Advisor Center, which saves the proposed book as its own portfolio. When the advisor's ask was meeting-shaped, meaning an agenda or talking points, /pre-meeting is offered among them too.